An .mcpb file, the package for a custom desktop extension (a local MCP server for Claude Desktop), can be shared directly with specific users or teams for private distribution. For broader distribution, the developer can submit the extension to the official directory. The two routes update differently. Extensions from the official directory update automatically by default, whereas users of a privately distributed extension need to install updated .mcpb files manually.